**Getting a key into a pod's Secret without showing it**

To store a key in Kubernetes with nothing echoed to the screen and no value passed through `--from-literal`, read it silently and feed it to `kubectl` through `/dev/stdin`. This is the approach for the key of the self-hosted Agent Proxy in Claude Code:

```bash
read -rs KEY && [ -n "$KEY" ] && printf '%s' "$KEY" | kubectl --context '<context>' -n '<namespace>' create secret generic '<secret>' --from-file=agent-proxy-key=/dev/stdin; unset KEY
```

Use your own terminal and fill in the three quoted placeholders. The result is a new Secret whose only content is the proxy key.